**Setting your own prices for budgets**

Setting your own prices replaces the defaults that a self-hosted Claude Managed Agents server applies to session budgets. Those defaults are Anthropic's list prices as of the release you run. Custom prices are required in two cases: when a budget should count running time, and when you use a budget with your own model ID. The budget amount itself is in cents, so "500" is $5.